Full-stack developer Inès moves between backend routes and frontend components all day. The backend team has testing habits and the frontend team has component conventions, and she keeps two notes files to paste from depending on which side she is editing.

Claude Code lets each subdirectory hold its own skills, which are instruction sets that load on demand when Claude judges them relevant. The two teams store theirs next to their code:

```text
packages/api/.claude/skills/api-testing/
packages/web/.claude/skills/component-patterns/
```

When Claude works on a file in `packages/api/`, it can load the api-testing skill, which teaches the API package's testing patterns. When it works on a file in `packages/web/`, it can load component-patterns, which describes the frontend's component conventions. Inès turns each notes file into a `SKILL.md` inside the matching folder and commits both with the code they describe.